**Two SDK edits that take computer use out of beta**

An application that upgrades Claude's desktop control has two things to change in how it calls the SDK. First, the beta option goes away: Java code drops `.addBeta()`, Rust code drops `.add_beta()`, C# and Go code drop `Betas`, and the other SDKs drop `betas`. Second, the Messages API request is made with the standard client instead of the beta namespace. Raw HTTP callers simply stop sending `anthropic-beta: computer-use-2025-11-24` or `anthropic-beta: computer-use-2025-01-24`. These edits apply because the computer use toolset `computer_toolset_20260801`, unlike the earlier `computer_20251124` and `computer_20250124` versions, is sent with no beta header.